# Code review: a per-step token counter for the TypeScript Claude Agent SDK

The pull request aims to report token use for the main agent loop of a `query()` call. Its loop body reads:

```typescript
if (message.type === "assistant") {
  inputTotal += message.message.usage.input_tokens;
  outputTotal += message.message.usage.output_tokens;
  steps += 1;
}
```

**What is right.** The access path is correct. A TypeScript assistant message holds a nested `BetaMessage` at `message.message`, and both the `id` and the `usage` token counts live there. If this counter is ported to the Python Agent SDK, the matching fields are `AssistantMessage.usage` and `AssistantMessage.message_id`.

**Output tokens come from the wrong place.** On an assistant message, `output_tokens` is only a placeholder. Per-step numbers can be trusted for input and cache tokens once duplicates are removed, but output has to be read from the result message. Please delete the `outputTotal` line from this branch.

**Subagent messages leak in.** The goal is a main-loop figure, so the condition needs `!message.parent_tool_use_id`, which filters out messages from subagents.

**Nothing guards against repeated IDs.** The `id` is available but unused, so messages that share one are all counted, and `steps` counts messages rather than request/response cycles. A set of seen IDs fixes both problems, and its size replaces the manual counter.

Requested version:

```typescript
const seenIds = new Set<string>(); // declared before the loop

if (message.type === "assistant" && !message.parent_tool_use_id) {
  if (!seenIds.has(message.message.id)) {
    seenIds.add(message.message.id);
    inputTotal += message.message.usage.input_tokens;
  }
}
if (message.type === "result") {
  outputTotal += message.usage.output_tokens;
}
```

After the loop, report `seenIds.size` as the number of steps.